**How to find out what Anthropic Sandbox Runtime blocked on Linux**

When a process running under Anthropic Sandbox Runtime (srt) touches a restricted resource, srt blocks the operation at the OS level and the call returns `EPERM`. It also logs the violation through platform-specific mechanisms and notifies the user, which in Claude Code triggers a permission prompt. Bubblewrap, the sandboxing tool srt uses on Linux, has no violation reporting built in, so the srt README points to `strace`.

**Step 1. List every denial.**

```bash
strace -f srt <your-command> 2>&1 | grep EPERM
```

**Step 2. Narrow to file operations.**

```bash
strace -f -e trace=open,openat,stat,access srt <your-command> 2>&1 | grep EPERM
```

**Step 3. Narrow to network operations.**

```bash
strace -f -e trace=network srt <your-command> 2>&1 | grep EPERM
```

**Step 4. Consider the seccomp filter.** Filesystem and network rules are not the only restrictions in force. On Linux, srt also applies a seccomp BPF (Berkeley Packet Filter) filter that stops processes from creating new Unix domain sockets for local IPC (inter-process communication) unless that is explicitly allowed. A `socket()` call for an `AF_UNIX` socket is intercepted and fails with `EPERM`.

The same filter blocks `io_uring_setup`, `io_uring_enter` and `io_uring_register`. This is deliberate: starting with Linux 5.19, `IORING_OP_SOCKET` would otherwise offer a way around the rule on `socket()`. A command that fails on one of those three syscalls has met the Unix socket protection.